**How do I make Claude Code keep going until something is actually done?**

*I'm tired of typing "continue" after every turn. Can I give Claude Code a finish line instead?*

Use the `/goal` command, whose form is `/goal [condition|clear]`. The text after the command is the condition, and once it is set, Claude keeps working across turns until that condition is met or the goal clears for another reason. For example:

```
/goal all tests in the auth module pass
```

To check on it, run `/goal` with no argument. Claude Code then shows the current goal, or the most recently met one. Put `/goal` at the very start of your message, because Claude Code recognizes a command only in that position.